**One row in our Claude OpenTelemetry destination list reads Failing, another reads Disabled. Neither label tells me much. How do I get details?**

Hover over each label in the **Delivery** column of the Claude Console. **Failing** appears when a delivery fails, and hovering shows the last error, such as "Timeout" or "HTTP error (status 404)". Hovering over **Disabled** shows why that destination is off.

The two states differ in effect. A disabled destination receives no spans: the Claude API drops them, and they aren't sent after you enable it again. The API disables a destination when its endpoint sends a `3xx` redirect or when all deliveries fail for 24 hours. The column itself can lag by up to a minute.